**We're adding a `policyHelper` to generate Claude Code settings at startup. Anything to watch for with our login enforcement?**

Yes: carry your login keys over into the helper's output. A policy helper is an executable named in your MDM policy or managed settings file, which Claude Code runs at startup to compute managed settings. When it outputs managed settings as a `managedSettings` object, that output replaces most settings in the policy or file.

So that login enforcement still applies, copy the values of these four keys into what the helper emits:

* `forceLoginOrgUUID`
* `forceLoginMethod`
* `forceLoginGatewayUrl`
* `gatewayInternalNetworks`

Leaving them only in the policy or file that names the helper isn't something to rely on once the helper's output takes over.